Sending `between_tools` in a `claude-sonnet-5-5` request rules out one route to refusal fallback, the mechanism by which another model serves a request that the first one declined. The unavailable route is the handler that C# applications attach to the `Handlers` property of their client. In the Anthropic C# SDK that handler is the beta class `BetaRefusalFallbackHandler` from the `Anthropic.Helpers` namespace.